No waitlist stood between eligible subscribers and Anthropic's proactive agent as of December 10, 2026, the day the company said the product's research preview was over. That agent, which looks at tools a user has connected, such as a calendar or email, and begins tasks unprompted, is called Claude Duet.